**Decision guide: missing data and limited space in the S&P Global equity research tear sheet**

The equity research template of S&P Global's tear-sheet skill, part of a partner-built plugin in the anthropics/financial-services repository, defaults to a single page. Data returned by the tools varies, and room on the page is scarce, so the skill sets rules for what to show, substitute or omit.

**Did the tools return segment revenue?** If so, include the Revenue & Segment Breakdown as a compact table with four columns: Segment, Revenue ($M), % of Total and YoY Growth. No qualitative paragraph accompanies it. Its purpose is to show analysts which business lines are driving growth. If not, leave the whole breakdown out; a blank or placeholder table is not allowed.

**Is consensus available for the quarter being reported?** When analysts' consensus estimates for that period come back from the tools, the headline earnings bullet becomes a beat/miss statement: "Revenue of $X beat/missed consensus of $Y by Z%." When they do not, the bullet reports absolute figures and growth rates only, and no consensus number may be fabricated.

**Does the data include sector-specific KPIs?** Key Operating Metrics shows two or three key performance indicators relevant to the sector, such as subscriber count, same-store sales or NIM (net interest margin). Lacking those, ROE and ROIC (return on equity and return on invested capital) are computed from financials already retrieved.

**Is the page running long?** Stock Performance goes first. It is a table of returns for 1 Month, 3 Month, YTD and 1 Year, and the skill judges it to have low analytical value for this audience. Key Operating Metrics is optional and can also be dropped when space is tight.